An unfamiliar login session turns up on the account of a translation agency's administrator, who holds the Owner role in Claude Enterprise. The servers and clusters show no sign of trouble. A developer proposes shutting down all four private links to the agency's glossary and project servers, just to be safe.

Those links are MCP tunnels, and archiving one is permanent. When only an Owner's account could be compromised, the response is narrower:

- Check each tunnel first.
- Archive only a tunnel that has an unknown certificate or token.
- If no tunnel has one, stop there and tell the engineer who runs the stack.

Suppose the check finds one token on the glossary tunnel that nobody recognizes. That tunnel is archived, and the later compromise steps, such as stopping its stack, apply to it alone. The other three stay in service.